**Q: Got a copy-paste prompt for an on-call handoff in Claude Cowork?**

This one is ready to paste into Claude Cowork:

```
Write the on-call handoff for my shift. Cover pages and incident channels from the last 7 days, CS escalations from #support-escalations, and production deploys. For each, note status (resolved, monitoring, still open), the one-line cause if known, and what the next on-call should watch. Write it to the on-call folder and post it to #oncall.
```

CS stands for customer support. Run the prompt with your on-call folder set as Cowork's working folder, since the brief is written there. The PagerDuty and Slack connectors, plus the optional GitHub connector, let Cowork read pages, channels and deploys. The Engineering plugin isn't required.